**Fidelity and its limits: a textbook passage on eval inputs for Claude API apps**

Fidelity, for an eval of an application built on the Claude API, means how closely the test inputs resemble what the application really receives. An eval runs the app over a set of inputs and grades each output, so its score says only as much as those inputs do. Candidate sources are tried in order, and the first one that is available and that the app's owner is comfortable using is taken.

Production transcripts or logs come first because they are the traffic itself. They may live in Datadog, a database, S3 or a logging endpoint, and they qualify only when retention rules and PII constraints allow their use.

Bug reports, support tickets and "this went wrong" examples come second. A channel or tracker often collects them already, and an input that someone complained about is frequently among the most valuable cases in a set.

Third are hand-written examples, five to ten that the developer recalls on request. Memory favors the salient case over the frequent one, so these serve as a seed and never as the whole set.

Last, and lowest in fidelity, is synthesis from the codebase: reading the system prompt, tool descriptions, docs and tests and generating inputs that exercise the flow. With nothing real to anchor on, such inputs come out simplistic, and steering them afterwards costs more than writing cases would have.

Fidelity has one important limit, which is durability. A set built on production data that must later be deleted cannot be re-run next quarter. Against that kind of set, a synthetic one that the team can keep is the better choice, despite its lower rank.